One-time preparation in a CI job or a script has its own point in Claude Code's hook lifecycle. Starting Claude Code with the `--init-only` flag triggers it. So does starting with `--init` or with `--maintenance`, provided Claude Code is in `-p` mode. Any user-defined hook (an automatically executed command, endpoint, MCP tool call, prompt or subagent) meant for that preparation is registered on the `Setup` event.